**Q: Safari version gotchas for Zoom Meeting SDK Web gallery view and screen sharing?**

There are two, both footnoted in the browser support reference of the Zoom plugin in anthropics/knowledge-work-plugins.

Gallery View, which shows 25 videos, has three requirements on Safari: Safari 17.0 or later, macOS Sonoma, and SDK v2.18.0 or later.

Sending a screen share from Safari depends on which of the SDK's views your app uses, Component View or Client View. Component View supports it. Client View requires Safari 17 or later running on macOS 14 Sonoma or later. Receiving a screen share on Safari carries no such condition.